**Agentic workflows at bunq**

The neobank bunq describes its approach to AI in terms of agentic workflows, which its Machine Learning Engineering Lead characterizes as AI working together with code. In Anthropic's customer story about the bank, the lead said: "From the very beginning, our goal with AI has been simple: make life easy for our users. To do that at scale, we built agentic workflows where AI works hand-in-hand with code to solve problems."

The work started with Finn, which bunq released in 2023. Finn was at first a conversational assistant for searching one's finances and navigating the bunq app. The bank went on to build a multi-agent system able to investigate issues, process documents and execute complex banking operations. This system can securely act on behalf of users on the condition that they ask it to.

Claude has several jobs in bunq's workflows. One is investigation: for failed payments, transaction disputes and account issues, bunq has Claude plan the steps of an inquiry and carry them out autonomously. A second is document processing, where image recognition is used to handle receipts and verify documents automatically.

A third job is onboarding, the process of taking on a new customer. bunq uses Claude to automate its verification processes, and the customer story reports that opening an account came down to 5 minutes. The same task once took days and involved paperwork and branch visits.